# Answers for customer-facing teams when end customers apply to Anthropic for ZDR

These answers are for vendors that build a product on the Claude API and whose customers ("end customers") apply directly to Anthropic for zero data retention (ZDR) on Covered Models. Such a vendor runs two workspaces: one with ZDR for approved end customers, and one with 30-day retention for everyone else.

**A customer says Anthropic approved them. Do they have ZDR now?**
Approval alone doesn't give them ZDR. It starts to apply only after you route their requests through the ZDR workspace, and you should tell the customer this directly.

**What do we look at before rerouting?**
Read the customer's user profile, the record you created for them in the Claude API. The field is `programs.efs.features.data_retention_exemption.status`, and an approved customer has the value `active`. If it holds a different value, or the status is missing, their requests belong in the 30-day retention workspace.

**The customer also offers Claude to its own customers. Does that traffic move too?**
It doesn't. ZDR extends to the end customer's internal use only. Requests made on behalf of their own customers remain in the workspace with 30-day retention, so one approved customer can have traffic in both workspaces.

**We've decided to end ZDR for one customer. What comes first?**
The notice comes first. Let the end customer know, and only afterward send their requests to the workspace with 30-day retention.